Rashid maintains the database behind a logistics company's dispatch desk. Dispatchers phone drivers all day through an embedded Zoom dialer, and he needs a way to store the live events from each call and later match them to the finished record.

The phone skill of the Zoom plugin for Claude, a partner-built plugin in Anthropic's knowledge-work-plugins repository, handles this in the Persist stage of its Zoom Phone lifecycle. There are two steps. First, the app saves event snapshots keyed by `callId`, so that the snapshots from one call are filed under the same identifier. Second, once the call has completed, the app reconciles those snapshots to call history or call element records. Rashid stores each snapshot under its `callId` and runs the reconciliation only after completion.